To stop someone from accidentally linking a personal account to a work tool, a Claude admin can require that a connector only ever connects through the identity provider. The same requirement keeps work use and personal use cleanly apart, Anthropic says. This control over MCP (Model Context Protocol) connectors is one that admins can apply under enterprise-managed authorization.